`PermissionDeniedHookInput` is the input type for the `PermissionDenied` hook event in the TypeScript Agent SDK. On top of the shared `BaseHookInput` fields, it identifies the tool call through `tool_name`, `tool_input` and `tool_use_id`, and it supplies a `reason` string. An optional `mcp_server` field of type `McpServerProvenance` appears when the tool comes from an MCP (Model Context Protocol) server. That field requires Agent SDK v0.3.274 or later.

```typescript
type PermissionDeniedHookInput = BaseHookInput & {
  hook_event_name: "PermissionDenied";
  tool_name: string;
  tool_input: unknown;
  tool_use_id: string;
  reason: string;
  mcp_server?: McpServerProvenance;
};
```